`SessionStatusChanged` is the event that the `ZoomSDKManager` C++/CLI wrapper exposes to C#. The Zoom plugin's SDK wrappers guide (anthropics/knowledge-work-plugins) says its handler must touch UI controls on the UI thread, and shows a different call for each framework.

WPF:

```csharp
private void OnSessionStatusChanged(string status, string message)
{
    // Must invoke on UI thread
    Dispatcher.Invoke(() => {
        StatusLabel.Content = $"{status}: {message}";
    });
}
```

WinForms:

```csharp
private void OnSessionStatusChanged(string status, string message)
{
    // Must invoke on UI thread
    this.Invoke((MethodInvoker)delegate {
        statusLabel.Text = $"{status}: {message}";
    });
}
```